**Delivering a URL so that a Managed Agents agent can fetch it**

Put the address in a user message when you want an agent on self-hosted Claude Managed Agents 0.20.0 to retrieve a page. Where a URL came from matters on this release: one supplied only through a system prompt, for instance, falls outside the accepted sources and is refused, even if the same setup worked on 0.18.0. Review agents with links written into their system prompts before upgrading, because the source restriction applies to their `web_fetch` calls.